Use case guides, one of the Claude Platform learning resources, go into depth on building common use cases with Claude. They are written as production guides. The overview page for the set is at https://platform.claude.com/docs/en/about-claude/use-case-guides/overview. In format they differ from Courses, which consists of step-by-step lessons, and from the Claude Cookbook, which consists of replicable code samples and implementations.